`data_only=True` is an option of openpyxl's `load_workbook` that reads the calculated values of cells:

```python
load_workbook('file.xlsx', data_only=True)
```

The xlsx skill in the excel-demo of anthropics/claude-agent-sdk-demos recommends the option for that purpose and attaches a warning to it. If a workbook opened with `data_only=True` is saved, its formulas are replaced with values and are permanently lost.